`CLAUDE_CODE_EVEN_MORE_DANGEROUSLY_SKIP_PERMISSIONS` turns off Claude Code's prompt for critical-path `rm` and `rmdir` commands in `bypassPermissions` mode, on v2.1.311 or later. Set it only in an isolated environment whose contents you can afford to lose, since `rm -rf ~` can then run without asking. The syntax depends on the shell.

macOS, Linux, WSL:

```bash
export CLAUDE_CODE_EVEN_MORE_DANGEROUSLY_SKIP_PERMISSIONS=1
claude --permission-mode bypassPermissions
```

Windows PowerShell:

```powershell
$env:CLAUDE_CODE_EVEN_MORE_DANGEROUSLY_SKIP_PERMISSIONS = "1"
claude --permission-mode bypassPermissions
```

Windows CMD:

```batch
set CLAUDE_CODE_EVEN_MORE_DANGEROUSLY_SKIP_PERMISSIONS=1
claude --permission-mode bypassPermissions
```